**curl, Bedrock Stream Events, SigV4 flag already set. Where do my AWS access key, secret and session token go?**

The key pair goes in `--user`, and the token goes in a header. For the Stream Events endpoint, which streams a Managed Agents (beta) session's events on Amazon Bedrock, Anthropic's example pairs the AWS Signature Version 4 option with the credentials like this:

```bash
--aws-sigv4 "aws:amz:$AWS_REGION:bedrock" \
--user "$AWS_ACCESS_KEY_ID:$AWS_SECRET_ACCESS_KEY" \
-H "x-amz-security-token: $AWS_SESSION_TOKEN"
```

Inside `--user`, the access key ID comes first and the secret access key second, joined by a colon. The session token is not appended to that string; it is sent as the value of `x-amz-security-token`. All three arguments use double quotes so that the shell substitutes the environment variables.